**I always ask for `offline_access` in OAuth flows out of habit. Should the sign-in request from my connector's sign-up flow include it?**

Drop it from `scope` in this flow. When your authorization server sends its sign-in request to `auth.claude.com` while a person is adding your connector, a new sign-in that includes `offline_access` can end the refresh token that your product holds for that person. A habit that looks harmless could therefore cost your main product a token it already has.

If you need a refresh token, ask for `offline_access` at a different moment: when the person signs in with Claude from your product itself. Signing in with Claude is a beta service, so its parameters and behavior can change.